A product manager keeps hitting the same wall. A customer describes a strange failure, and her current recording tool kept only a fraction of visits, so that particular one was never saved.

Keeping only a fraction of sessions is called sampling. Subtext, a session replay product built for AI agents, says in its Claude marketplace listing that it captures every session without sampling. The listing presents this under the label "Cost-effective" and says the result is that a team will "never miss a critical user experience or bug report."

Recording everything raises a second worry for her, since nobody on the team could watch it all. The listing's answer is that agents review the sessions that matter most. Both the cost claim and the coverage claim are Subtext's own.